At a warehouse-robotics firm, the firewall in front of the agent server matches on URL paths, and each of its rules starts with `/cma-onprem/`. The rules date from release 0.14.0. A developer preparing the upgrade asks the network team whether anything has to change.

It does. After self-hosted Claude Managed Agents is upgraded from 0.16.0 or earlier, the new release calls `/cma-server/` paths. Requests can fail at a proxy or firewall that has rules only for the earlier prefix.

The change is an addition. For each `/cma-onprem/` rule, create the same rule for `/cma-server/`, and do so while the old release is still running. Leave the `/cma-onprem/` rules in place, since old sandboxes and the console on your server continue to use those paths.